**If I remember right, Anthropic groups its 2026 coding trends into three buckets. Is that correct, and what are they?**

That's correct. Anthropic's 2026 Agentic Coding Trends Report divides its eight predicted trends among three categories. Foundation trends are the ones Anthropic believes will reshape how development work happens. Capability trends look to expand what agents can accomplish. Impact trends are those Anthropic anticipates will affect business outcomes and organizational structures. Taken together, the grouping moves from how software gets built, to what AI agents can do, to the effects on companies, and all three sets are framed as predictions rather than established results.